**Q: We already ran `Remove-ClaudeUserData.ps1` on our returned laptops a while back, so those are done, correct?**

Some may need another pass. `Remove-ClaudeUserData.ps1` is the script for returned Windows devices, and Claude Desktop v20.10192.0 (2026-12-29) changed what it deleted for third-party (3P) deployments. The new version also removed third-party data on devices where an earlier .exe install had been removed, along with data that Claude Setup had put aside.

Administrators had two things to do: get the new script, and run it again on devices that had such an install. Check which of your returned laptops once had the .exe install, and rerun the updated script on those.